On zero data retention (ZDR), strict tool use has a qualified eligibility. The feature, enabled by `strict: true` on a Claude API tool definition, makes Claude's tool inputs follow a JSON Schema. Prompts and Claude's outputs are not stored, but the JSON schema is still cached for up to 24 hours since last use. Restrictions also apply to Covered Models.